The normalization ladder in the Claude for Manufacturing `data-consolidate` skill is a sequence of five transformations, called rungs, for making identifiers from different plant systems comparable. They are applied in order: (1) trim leading and trailing whitespace, since manual exports constantly carry trailing spaces; (2) normalize case, folding to a single case for comparison only; (3) normalize punctuation; (4) restore lost leading zeros; (5) strip the revision suffix. Each rung is more aggressive than the last, so stopping early is safer than going further than needed.